FINNY's connector for Claude lets users review a campaign's results in the form that FINNY's own campaign page shows them. The figures include the people contacted or scheduled, along with messages sent, opens, replies, clicks and social connections. Rates are given both by channel and by step. The connector's tool list includes `get_campaign_performance`.